**Q: Which settings should I treat as frozen before I publish an OAuth app for Sign in with Claude?**

Settle the homepage's hostname and the full set of redirect URIs, the addresses that the browser returns to after sign-in. Changes after publishing can start a review and limit who can sign in. A redirect URI added at that stage must also be on a proven domain, one where your organization has shown control through DNS.

If the app is a confidential client, meaning that it has a back end, client authentication must be set up too, with either a client secret or a signed JWT. A public client has no credential and skips that. These rules apply to the Sign in with Claude beta in the Claude Console.